# Incident review: an unauthenticated MCP connection in Claude Managed Agents

**Summary.** A team moved its internal ticketing MCP (Model Context Protocol) server to a new subdomain and updated the agent definition. The credential in the vault, the Anthropic-managed credential store attached to sessions, still named the old address. For an afternoon, sessions reached the server with no token.

**The agent after the move:**

```json
{
  "mcp_servers": [
    { "type": "url", "name": "tickets", "url": "https://mcp2.example.com/mcp" }
  ],
  "tools": [
    { "type": "mcp_toolset", "mcp_server_name": "tickets" }
  ]
}
```

The `static_bearer` credential kept `https://mcp.example.com/mcp/` as its `mcp_server_url`.

**Cause.** Managed Agents authenticates MCP servers only with vault credentials of type `mcp_oauth` or `static_bearer`, injecting the token when the agent connects to the credential's URL. A changed subdomain breaks that match, as a changed path or a non-default port would. With nothing matching, the platform still attempts the connection, without authentication.

**A false lead.** The first suspect was the trailing slash on the credential's URL. It was harmless. URLs are normalized before comparison: scheme and host are lowercased, and default ports and trailing slashes are stripped. The slash had been there for as long as the old setup worked.

**A second gap found during review.** The deployment check counted a successfully created session as proof of working MCP access. That inference fails even when URLs match, because an invalid vault credential for a declared server does not block session creation. The failure is described in a `session.error` event.

**Actions.** The team stored a credential for `https://mcp2.example.com/mcp`, added the vault to its checklist for URL changes, and made the deployment check read `session.error` events.